**Incident review: a rollback that could not restore `top_k`**

*Summary.* A service that writes product descriptions calls `claude-opus-4-8` on the Claude API. A release added a custom `top_k` value to each request and also moved the service to API version `2026-10-21`. Every call then came back with a 400 error.

*First response.* The on-call engineer blamed the version change and reverted only that part, leaving the custom `top_k` in place. The 400 errors continued.

*Why the rollback failed.* An API version older than `2026-10-21` does not preserve custom sampling values on Claude 4.7 and later models or on Claude Mythos Preview. On those models, a non-default `temperature`, `top_p` or `top_k` produces a 400 error under the earlier versions too. Because `claude-opus-4-8` belongs to that group, the request was rejected both before and after the revert.

*Root cause.* Anthropic's list of API parameter deprecations gives `temperature`, `top_p` and `top_k` a single status: removed in API version `2026-10-21`. The three parameters are treated alike, with identical error behavior and an identical recommended replacement. Swapping `top_k` for `top_p` or `temperature`, which one engineer proposed during the incident, would therefore have failed in the same way.

*Resolution.* The team returned to `2026-10-21`, deleted `top_k` from the request, and described the desired style of the product descriptions in the prompt. That is the fix whenever a request under `2026-10-21` carries any of the three parameters and gets a 400 error: take them out and guide the model's behavior with prompting.

*Follow-up.* The team will search its other Claude API services for all three parameter names.